Users of Deal Desk, Anthropic's Claude Managed Agents workshop app in anthropics/cwc-workshops, can tab into the thread of each research sub-agent. Two routes in the finished solution make that possible. The per-thread feed of `threads.events.*`, sent as server-sent events (SSE), comes from `app/api/stream/[id]/thread/[threadId]/route.ts`. The row of tabs itself is populated by a `threads.list` call in `app/api/session/[id]/threads/route.ts`.